A person types a question into an app that never mentions Claude, and the app forwards it to the Claude API. Anthropic associates that request with the organization of the company that runs the app, because every API call is tied to the organization making it. The term for such a person is an end customer: a customer who reaches Claude through another company's product or platform.